Prompts that a fitness chain's screener flags are still getting answers from Claude. The screener raises an exception on a match, its web framework turns that into HTTP 403, and the developer assumed "forbidden" meant blocked.

Under Inference hooks, a Claude Enterprise-only feature, an error status never counts as a deny. Anthropic treats three kinds of reply from the AI security server as a webhook failure: any non-200 status, a verdict that can't be parsed, and an `action` other than `"allow"` or `"deny"`. The organization's failure handling setting then decides instead, either blocking the request or letting it proceed without inspection. With **Allow the request** selected, the flagged prompt goes through.

The fix is to answer HTTP 200 with a real verdict:

```json
{
  "action": "deny"
}
```